**We log every event our client sends during a Managed Agents session. My plan was to replay that log into a new session through `initial_events`. Any reason that wouldn't fly?**

It fails if the log contains tool results or interrupts. When a Claude Managed Agents session is being created, no agent turn exists yet, so the tool-result kinds have nothing to respond to: `user.tool_confirmation`, `user.tool_result` and `user.custom_tool_result` are all rejected in `initial_events`. `user.interrupt` is rejected too, since there is no turn for it to stop.

Filter the log down to the two accepted types, `user.message` and `user.define_outcome`, before passing it. One leftover event of a rejected kind causes the entire create request to fail, and no session is created.